A localization specialist pastes accented text and symbols into a chat demo and wonders whether anyone checked how the display copes with unusual characters, or with a message that arrives empty or broken.

For the Browser Use Demo in Anthropic's claude-quickstarts repository, the README says that `test_message_renderer.py` addresses this. The file tests `MessageRenderer`, the demo's class for rendering messages, and Unicode and special character handling is one of its areas. It also covers initialization with various state configurations, rendering of all message types (string, dict and `ToolResult`), and conversation history rendering with complex structures. Edge cases include empty messages, None values and circular references. Error handling covers malformed data, missing fields and exceptions, and performance with large messages is tested as well.

He can run that file alone:

```bash
pytest tests/test_message_renderer.py -v
```